**Q: Odd one. My MCP tool returns images, and I figured that if my Claude deployment in Microsoft Foundry couldn't take them, I'd see a 400. No error shows up, so the images are getting through?**

Not if the deployment is hosted on Azure. In that hosting option, Foundry deployments replace images from MCP tools with text and raise no error, so a clean response is no evidence that the images went through as images.

Your expectation fits other limits of Azure hosting. Code execution, Agent Skills, programmatic tool calling, the Files API and later web search and web fetch versions all return `400 Bad Request` on those deployments. MCP tool images are treated differently, with a silent substitution.